**Q: My self-hosted Agent Proxy log is full of `agent_proxy_forward_complete` lines with `http_status` 401. I put api.anthropic.com in our bundle to be safe, since Claude Code obviously needs it. Why the 401s?**

That bundle entry may be the problem. Repeated `agent_proxy_forward_complete` lines whose `http_status` is 401 can be caused by a bundle credential for `api.anthropic.com`. They can also come from listing that host in a bundle's allowed domains when the runner registers directly. In both cases the fix is the same: remove `api.anthropic.com` from your bundles' credentials and from their allowed domains. Check all of your bundles, not only the one you edited last.